When a user mentions Subbly, the ecommerce platform, or brings up their Subbly store or shop, one part of the Subbly Ecommerce Toolkit plugin is meant to be used. It is the place to begin any Subbly task, whatever area of the store is involved. Among the six components shown on the plugin's Claude marketplace listing, this one comes first and carries the platform's own name: `subbly`.